**I've used plenty of Claude connectors and like to know the tool names up front. What does the Tines 3B one expose on the workflow-building side?**

Four names to know from the Tines 3B connector's tool list are `create_workflow`, `edit_file`, `bash`, and `commit_changes`. They appear in the Claude marketplace listing along with tools for executions, app connections, administration, and reports. The listing describes the building capability as creating a workflow, authoring and editing its steps, running code in a sandbox to test them, checkpointing changes, and publishing live. In git-synced spaces, changes publish as a pull request to the connected repo instead.